A developer is writing a feature sheet for a warehouse scheduling agent built on Claude Platform. The sheet has one row per capability and a column for data retention status. One row is still blank: the agent's ability to reason about each dock availability result before booking a slot.

That capability is interleaved thinking, in which Claude thinks between tool calls as part of adaptive thinking. It is eligible for zero data retention, abbreviated ZDR. The eligibility carries a condition: restrictions apply to Covered Models. An accurate entry reads "ZDR eligible, with restrictions for Covered Models". To finish the row, the developer should check whether the model that the agent uses is a Covered Model.